Part 5 of the cold-start-interview skill in the ip-legal plugin (Anthropic's claude-for-legal GitHub repository) is titled Escalation and is budgeted at 1-2 minutes. It tells Claude to ask two things about each of three kinds of finding: who gets the memo, and who decides what to do. The three are a clearance conflict, meaning a meaningful hit on a proposed mark; an FTO (freedom-to-operate) blocker, meaning a patent the product plausibly reads on; and OSS (open source software) copyleft, meaning a GPL-family dependency in a product the company distributes.